**Briefing: the Looker plugin in the Claude plugin marketplace**

Looker is the name of a plugin listed in the Claude plugin marketplace on claude.com. Its page is at https://claude.com/marketplace/plugins/looker.

*Purpose.* The listing describes the plugin in a single sentence: "Connect to Looker and interact with your data using LookML." That sentence names two activities. The first is connecting to Looker, the product that gives the plugin its name. The second is interacting with the user's data, and LookML is the stated means of doing so.

*Status.* The Looker plugin carries the label "Anthropic verified", which appears on the marketplace page directly beside the description.

*Adoption.* The marketplace page shows an install counter, which read 365 when the listing was recorded. That number is a snapshot from one moment.

*Summary of the entry.*

- Plugin name: Looker
- Where it is listed: the Claude plugin marketplace on claude.com
- Label: Anthropic verified
- What it connects to: Looker
- How users work with their data: using LookML
- Installs shown when recorded: 365